Many applications share the Microsoft tenant of a furniture retailer, and only the assembly-instructions helper on Azure Kubernetes Service (AKS) should be let through to Claude. In Workload Identity Federation (WIF), that decision sits in the Anthropic federation rule, which tests claims of the Entra-issued token. The value that singles out the workload is the Object (principal) ID of its user-assigned managed identity:

```bash
az identity show \
  --resource-group <RESOURCE_GROUP> \
  --name claude-inference-identity \
  --query principalId -o tsv
```

Microsoft Entra writes this ID into two claims, `sub` and `oid`. The federation rule matches on `oid`, so the command's output is the value to enter for that claim. A tight `oid` match limits which identities can exchange a token. The identity's Client ID is a separate value that shows up in `azp` on v2.0 tokens, and it should not be entered as `oid`.